**Q: Can I stop people from importing their personal claude.ai accounts into our Claude Desktop on 3P deployment?**

Use the organization allowlist. In Claude Desktop on 3P, which runs inference through a third-party provider, set `allowedOrganizationUuids` under `claudeAiImport`. It requires version 2.26454.0 or later. Import is then limited to the claude.ai organizations you list, by sign-in only, and personal accounts are refused.

The allowlist has side effects to plan for: it turns off import from a file and import from earlier local sessions. It doesn't affect the automatic import of earlier third-party sessions, the background step for computers that already ran Claude Desktop on 3P under an earlier configuration.